**Should my app treat summarized thinking the same way on every Claude model?**

It shouldn't assume so, because with `display: "summarized"` two things depend on the model.

Timing is the first. The summary either streams while Claude thinks or arrives after the reasoning ends. On Claude Opus 5.6 and Claude Sonnet 5.6, each block's summary arrives once the reasoning in that block is over, and no request setting makes it stream sooner.

Level of detail is the second. On Claude Opus 4.6, Claude Sonnet 4.6, Claude Opus 4.5 and Claude Haiku 4.5, the first few lines of the summary are more detailed than the rest. In every case the text keeps the key ideas and is not the raw thinking.